One Ruby helper method at a meal-kit company builds every Claude request and always attaches a fixed number of tokens for reasoning. It works with Claude Sonnet 4.6, but a teammate who points it at Claude Opus 4.7 gets a 400.

The parameter involved is `budget_tokens`, and its status varies by model:

- **Removed (400 if sent):** Fable / Mythos 5/5.1/5.2, Opus 4.7 and later, Sonnet 5 and later.
- **Deprecated:** Opus 4.6 and Sonnet 4.6.

That explains why the helper still passes on Claude Sonnet 4.6 and fails on Claude Opus 4.7. The mode to use on Fable / Mythos 5/5.1/5.2, Opus 4.6+ and Sonnet 4.6+ is adaptive thinking, which takes no budget. In the Anthropic Ruby SDK it looks like this, shown with Claude Opus 5.6:

```ruby
message = client.messages.create(
  model: :"claude-opus-5-6",
  max_tokens: 16000,
  thinking: { type: "adaptive" },
  messages: [{ role: "user", content: "Scale this stew recipe from 2 to 6 servings." }]
)
```